**`atom`, `read`, and `update`**

`atom`, `read`, and `update` are three JavaScript helpers that a Claude Code mod imports from `'claude-code'` to work with `$.state`, its reactive session storage. `atom` names a value and sets its default, `read` returns the value, and `update` writes it. They call `$.state.get` and `$.state.set` on the mod's behalf. Each has its usual place in the module:

```javascript
import { atom, read, update } from 'claude-code'

// Top of the module
const count = atom({ plugin: 'hello-tabs', key: 'count' }, 0)

// In the ui.render hook
const n = await read($, count)

// In a Button
onPress: () => update($, count, (value) => value + 1)
```